**How to list an MCP server's tools from a Python client and check the result**

These steps follow the example project in the Claude Academy course on Claude with Google Cloud's Vertex AI, which uses the Python SDK for the Model Context Protocol (MCP). The project's custom `MCPClient` class, in `mcp_client.py`, needs two essential functions: `list_tools`, which fetches every tool available on the MCP server, and `call_tool`, which executes one particular tool there. The application's CLI code relies on both in its interactions with Claude. This guide covers `list_tools`.

**1. Add the method to the class.** The session is the connection to the MCP server, and it has a built-in `list_tools` function. Await that function and return the `tools` field of what comes back:

```python
async def list_tools(self) -> list[types.Tool]:
    result = await self.session().list_tools()
    return result.tools
```

**2. Call it from the testing harness.** The client file includes a harness that connects to the server and runs commands against it. `MCPClient` is opened with `async with`, as an async context manager, and receives the server's command and arguments:

```python
async with MCPClient(
    command="uv", args=["run", "mcp_server.py"]
) as client:
    result = await client.list_tools()
    print(result)
```

**3. Run the client file.**

```
uv run mcp_client.py
```

**4. Read the output.** It should be a list of the server's available tools, with their descriptions and input schemas. In the course project, look for the tools that the example server defines, such as `read_doc_contents` and `edit_document`.